**Patent Mode and Civil Mode in /claim-chart: A Comparison**

The `/claim-chart` skill in the litigation-legal plugin of Anthropic's claude-for-legal repository has two modes. Patent mode (`--patent`) charts patent claims, and civil mode (`--civil`) charts the elements of a cause of action or defense. Both modes color spreadsheet cells by state, which is the status assigned to an element, but they use different state names.

| Color | Patent mode | Civil mode |
|---|---|---|
| White | `mapped` | `supported` |
| Yellow | `construction-dependent`, `partial` or DOE (doctrine of equivalents) | `partial` or `disputed` |
| Orange | `needs-evidence` | `needs-discovery` |
| Red | `not-found` | `gap` |

The workbooks also differ in their extra sheets. A chart in either mode has a `_gaps` sheet that collects each `gap`, `needs-evidence` or `needs-discovery` row and states what remains to be obtained. Patent workbooks alone carry two more: `_claim-parse`, which shows how the claim was decomposed into elements, and `_constructions`, which lists disputed terms and the constructions assumed for them.

File names reveal the chart type, and each pattern applies to the md, csv and xlsx outputs:

```
claim-chart-infringement-[patent#]-claim[#]-[target]-YYYY-MM-DD.{md,csv,xlsx}
claim-chart-invalidity-[patent#]-claim[#]-[ref]-YYYY-MM-DD.{md,csv,xlsx}
element-chart-[count-slug]-[side]-YYYY-MM-DD.{md,csv,xlsx}
chart-review-[subject]-YYYY-MM-DD.{md,csv,xlsx}
```

The first two lines cover patent infringement and patent invalidity charts. The third is for civil charts, identified by count and side, and the fourth is for reviews of an existing chart.